**Giving Claude standing guidance in a Slack channel**

Guidance that Claude should read in every session of a Slack channel can run up to 8,192 characters. White space at the start and end doesn't count toward that limit, since it is trimmed first. In claude.ai the field is **Channel instructions**, which shouldn't be confused with **Instructions**, the label for a Bundle's separate instructions. In the Claude Tag API, a beta for Claude Enterprise organizations only, this text goes in the `instructions` setting.